The new certificate enters service during the step that issues it, when you replace your own supplied certificate authority (CA) on a Helm install of a Claude Enterprise MCP tunnel. In that step, each cluster gets a Secret holding the new CA and key, `certificates.caSecret` is pointed at it, and setup runs through an upgrade with `setup.force=true`. That change of certificate can't be reversed with `helm rollback`.